A `.claude/<plugin-name>.local.md` settings file can be edited by hand, according to the examples in the plugin-dev toolkit's plugin-settings skill, which use vim for the job. The edits do not apply to the running session. They take effect only after the user exits Claude Code and starts it again, because hooks can't be hot-swapped.

```bash
# Edit settings
vim .claude/my-plugin.local.md

# Changes take effect after restart
exit  # Exit Claude Code
claude  # Restart
```